Take two claude.ai Security posture controls that nobody has attested to. For `sso_enabled`, an automatic control, the check of its current value against the recommended value supplies the result. For `oauth_conditional_access`, a manual control, only a person's attestation can decide the result, and none is in effect. Its result is therefore Not attested, which has the identifier `not_attested`.